After working on three continents, a civil engineer has medical paperwork in several languages, some of which he barely reads. He wants to understand what each document says and see the events in order.

The Claude marketplace plugin Health Data Avatar (HDA) describes features that fit this problem. Its listing states that HDA parses files in multiple languages and summarises them in the user's preferred language, so he could read the summaries in the language he knows best. The listing also says that HDA builds timelines, which would put his records in sequence, and that it turns fragmented records into AI-readable context, meaning material in a form that Claude can use. The listing does not name the supported languages, so he would need to check that his are covered.